**A course an employee says she took is missing from the report**

An engineer tells her manager, Kwame, that she signed up for a Claude course last spring, yet the company's training report has no row for it. The report is built on the Claude API's List Academy Enrollments endpoint, `GET /v1/organizations/academy/enrollments`.

Two conditions decide what that endpoint returns. The person must be a current member of the organization, and the enrollment (a record of her progress in one Claude Academy course) must count toward that organization. Usually an enrollment counts toward whichever organization the member was signed in to at the moment of enrolling. Kwame's first question to her is therefore which organization she was signed in to when she joined the course.

The endpoint is for Claude Enterprise organizations only, not Claude Platform (Claude Console) organizations or those with HIPAA readiness enabled.